# Design note: comparing Claude with OpenAI models in one test harness

**Goal.** Our harness already sends prompts through an official OpenAI SDK. We will add Claude models by pointing a second client at `https://api.anthropic.com/v1/`, where Anthropic's OpenAI SDK compatibility layer accepts Chat Completions requests.

**Prompts.** The current prompts were refined extensively against OpenAI models, so they are likely fitted to those models specifically. We will write a Claude variant of each, following Anthropic's Prompting best practices guide, and record which variant produced each result.

**Model selection.** The `model` field takes Claude model names such as `claude-opus-5-6`. The harness configuration needs a Claude name for each Claude run.

**Sampling several answers.** The harness currently requests several completions at once by raising `n`. The compatibility layer requires `n` to be exactly 1 and returns a 400 error for any other number. For Claude, the harness will send one request per sample.

**Throughput.** One request per sample raises the request count. Traffic through the layer follows Anthropic's standard rate limits for the `/v1/messages` endpoint, so we will size the harness's concurrency against those limits.

**Fields that stay unchanged.** Output length can be set with `max_tokens` or `max_completion_tokens`, both fully supported. Streaming runs keep `stream` and `stream_options`, and tool tests keep `parallel_tool_calls`, since all three have full support. Our `stop` sequences carry over provided they are non-whitespace.